**Shift handoff note: onboarding plugin, Claude Plugins API**

**What happened today.** Our first Create a plugin call timed out with no response, so the plugin might or might not have been stored. I resent the create to find out, knowing how each answer would be handled:

- Success: the first call almost certainly stored nothing, and we use the new response.
- `409 plugin_name_taken`: we inspect the plugin already holding the name.
- Any other response: we treat it as another failed upload and act on its status.

The first resend returned a `5xx`, which put us back at an unknown outcome. I waited longer before the next one. That request returned the `409` with a `details.plugin_id`. The plugin was created by our key, after my first attempt, so I kept it.

**What is still open.** Members report that they cannot use the plugin's skills. A stored upload does not guarantee usable skills: the server also has to register them with claude.ai, and no field shows whether that finished. Please follow the troubleshooting steps for `registration_pending`. Rule out the version's content scan and the plugin's installation settings first. The plugin is not pinned to a served version, so the next step is to upload the same files as a version of it. That stores one more identical version, normally served at once, and members can then lose the plugin because of its content scan.

**Stopping rule.** Keep backoff between uploads. I set our own limit at three more. Past that, stop and contact support with the `request_id`.